`seedance-2.0-r2v` (Seedance 2.0 reference-to-video) keeps three primitives, or building blocks, that the QuickDesign skill says it depends on:

- the `@Image1` reference grammar
- a repeatable `--reference-image` flag for multi-product videos
- `--reference-audio` voice continuity for multi-segment videos

The image-to-video model `seedance-2.0-i2v` has none of them. In the skill's words, i2v "silently forfeits all three."